An engineer at an architecture firm maintains the deployment that lets claude.ai reach a drawings-index MCP server. To save time, she wrote a script that looks up digests in the registry and verifies their signatures. It passes, and she wonders if that suffices.

For a Claude Enterprise MCP tunnel it doesn't, because older signed releases also pass the signature check. The chart version and the three digests (chart, `tunnel-gateway`, `tunnel-client`) must come from the MCP tunnel releases page, not from the registry. Every digest starts with `sha256:`. If the signing identity changes, that page also supplies the new value for cosign's `--certificate-identity-regexp`.

One more step applies if the firm built images for a forward proxy on a different release: those images must be built again on the release being verified.